**I installed the `Anthropic` package and want to reach Claude on Amazon Bedrock. Do I just point `AnthropicClient` at it?**

Bedrock has a NuGet package of its own, `Anthropic.Bedrock`, separate from the main Anthropic C# SDK package. It contains two clients, and the Bedrock endpoint that you call decides which one you use:

| Endpoint | Client | Notes |
| --- | --- | --- |
| `bedrock-mantle` | `AnthropicBedrockMantleClient` | Takes an optional `MantleAwsClientOptions` config object |
| `bedrock-runtime` | `AnthropicBedrockClient` | For the `InvokeModel` API |

Find out which endpoint your project uses before you write the client setup. The mantle client's options object can be left out. The `bedrock-runtime` client accepts `AnthropicBedrockCredentialsHelper.FromEnv()` or explicit credentials.